**Worked example: recording a settlement with `/matter-close`**

This hypothetical case shows what the matter-close skill, part of the litigation-legal plugin in Anthropic's claude-for-legal repository, gathers when a dispute ends in settlement.

Counsel begins with the resolution type. The skill offers `settled`, `dismissed`, `judgment-for-us`, `judgment-against-us`, `withdrawn`, `consolidated` and `other`. Here the answer is `settled`, so counsel supplies the counterparty, the dollar amount and any structural terms. Had the dispute been merged into another matter, the choice would have been `consolidated`, along with the parent matter's slug, its identifier.

Final exposure comes later in the close. The skill defines it as the actual cost to the company: the settlement amount plus fees plus injunctive or structural cost. That total is set against the initial exposure range recorded at intake, to answer "did we call it?" Suppose this matter carried a reserve; the skill then also records reserve accuracy, meaning the booked figure versus the actual one.

For lessons, counsel is tempted to write "resolved favorably." The skill asks instead for two or three honest sentences on what went right, what was misjudged and what intake should have flagged sooner, since future counsel will reread them. It rates "Misjudged likelihood — plaintiff firm was more aggressive than expected" as the more valuable entry.

These answers fill the final entry appended to the matter's `history.md`, where the exposure comparison refers to the intake range in `matter.md`:

```markdown
## [YYYY-MM-DD] — Matter closed: [resolution-type]

**Resolution:** [narrative — what happened, on what terms]
**Final cost:** [amount + structural terms if any]
**vs. initial exposure:** [compare to matter.md intake range]
**Reserve accuracy:** [if applicable]

**Lessons:**
[2-3 sentences — honest retrospective]

**Related doc:** [settlement agreement / final order / etc., if provided]
```